After trimming unused columns to shrink her tool result, a hospital operations developer finds that her in-chat chart now shows NaN where a computed value used to be. She had kept every column named as a field. The payload-budgeting reference of the `build-mcp-app` skill (mcp-server-dev plugin, anthropics/claude-plugins-official) warns about this. When pruning columns to those a rendering spec references, walk the spec for both `field: "..."` keys and `datum.X` / `datum['X']` references inside expression strings. If the spec aliases a column through a `calculate` transform, the alias appears as `field:`, but the source column appears only as `datum.X`. A pruner that reads only `field:` keys drops that source column, and the widget is left with NaN.